A QA tester for a webinar startup finds that the button for automatic subtitles in their Windows Zoom client sometimes does nothing, and the app only says "failed." He asks for messages that tell users why.

The Windows Meeting SDK captions guide in the Zoom plugin (anthropics/knowledge-work-plugins) interprets each `SDKError` that `StartLiveTranscription()` returns. `SDKERR_SUCCESS` means transcription started. `SDKERR_NO_PERMISSION` means host rights are needed or the feature is disabled. `SDKERR_WRONG_USAGE` means the feature is not available in this meeting, and `SDKERR_SERVICE_FAILED` means the service failed to start. Here `g_captionController` is the `IClosedCaptionController`:

```cpp
SDKError err = g_captionController->StartLiveTranscription();
switch (err) {
    case SDKERR_SUCCESS:
        std::cout << "Transcription started" << std::endl;
        break;
    case SDKERR_NO_PERMISSION:
        std::cerr << "No permission (need host or feature disabled)" << std::endl;
        break;
    case SDKERR_WRONG_USAGE:
        std::cerr << "Feature not available in this meeting" << std::endl;
        break;
    case SDKERR_SERVICE_FAILED:
        std::cerr << "Service failed to start" << std::endl;
        break;
    default:
        std::cerr << "Error: " << err << std::endl;
}
```